# Briefing: The Zoom Plugin's Guest Mode Example

**Location.** Anthropic's `knowledge-work-plugins` repository on GitHub contains a Zoom plugin for Claude in its `partner-built` folder. The plugin's `zoom-apps-sdk` skill includes `examples/guest-mode.md`, at the full path `partner-built/zoom-plugin/skills/zoom-apps-sdk/examples/guest-mode.md`.

**Purpose.** The file shows how a Zoom App handles unauthenticated meeting participants who haven't authorized it.

**Setup.** Before the example detects a user's state, it imports `zoomSdk` from the `@zoom/appssdk` package and configures it with version `'0.16'` and four capabilities:

```javascript
import zoomSdk from '@zoom/appssdk';

await zoomSdk.config({
  capabilities: ['getUserContext', 'authorize', 'promptAuthorize', 'onAuthorized'],
  version: '0.16'
});
```

**Interface.** The UI pattern has three tiers, each rendered by its own function in the example:

- `showGuestView()` presents read-only or minimal content and a button labelled "Authorize App".
- `showLimitedApp()` presents more than a guest sees while staying restricted, with a button labelled "Authorize for Full Access".
- `showFullApp()` makes all features available under the heading "Full App Access".

**The authorize button.** Both restricted tiers give their button the id `authorize-btn`. The example attaches a click handler to that id and awaits `zoomSdk.promptAuthorize()`, the call that asks a guest or an unauthorized user to authorize the app. A try/catch block surrounds the call and writes any failure of the prompt to the console:

```javascript
document.getElementById('authorize-btn').addEventListener('click', async () => {
  try {
    await zoomSdk.promptAuthorize();
  } catch (e) {
    console.error('Authorization prompt failed:', e);
  }
});
```